**Slow sandbox or unexplained mount failure (Managed Agents on Amazon Bedrock, beta)**

Two situations share one error type in a Managed Agents session on Amazon Bedrock. In the first, an S3 mount fails for a reason that none of the narrower error types covers. In the second, the sandbox takes too long to become ready, and the error may arrive with `path` set to null. Either way, tools wait for a successful sandbox start before any of them executes there. The `session.error` event labels this `s3_mount_error`.